**Why Claude refuses to build, run, or open a URL in the simulator**

You ask Claude Code Desktop on macOS to build your iOS app, run it, or open a deep link on a simulated iPhone, and the simulator tools refuse. Those three actions execute on the Mac itself, outside the sandbox, so one settings combination blocks them. Look in your user, project, and local settings: if Bash sandboxing is on together with strict sandbox mode, that pair is the cause. The iOS Simulator pane, where these tools show their work, is in public beta.